**Q: I've never used Claude and I'm not ready to pay for Max or anything else. Is there a way to use it at no cost?**

Yes, there is a free version of Claude. Go to claude.ai and sign up using an email address. The condition is where you are: the free version is open to anyone in a supported location. This is separate from the paid individual plans, which are Pro, Max and Ultra. Those have no standard discounted pricing, so the free version is the standing no-cost way to use Claude.